**There's a screenshot sitting in our agent's `/memories` folder. Could Claude try to open it through the memory tool, and which formats count?**

It could, so plan for that in your handler. The tool description that Claude receives for the memory tool says the `view` command displays image files, and it names three extensions: `.jpg`, `.jpeg`, and `.png`. A request for an image has the same shape as any other `view` call:

```json
{
  "command": "view",
  "path": "/memories/dashboard.png"
}
```

Because the memory tool runs client-side, your application is what answers this call, and code that treats every path as a text file with numbered lines needs a branch for image paths.